**Q: Suppose a ticket says "sort the results by date" and the records have both a created date and an updated date. How should I prompt Claude Fable 5.1 for tasks that can be read two ways?**

Have it pick one interpretation and tell you which. Anthropic's suggested scope prompt for Claude Fable 5.1 covers ambiguity with this sentence:

```text
Where the task is ambiguous, implement the reading its wording and the surrounding code most directly support, state that assumption in your summary, and don't build for the other readings as well.
```

The sentence asks for three things. The model chooses based on the task's wording and the code around the change, it records that choice as an assumption in its summary, and it skips the alternatives. For your ticket, that means one sort order plus a note naming the date field used, not support for both.